**A standing instruction added while the session is under way**

Halfway through a research session, an operator wants metric units used from here on. The beta Claude Managed Agents API can append system-level context that covers the present turn and those after it. This works only if the agent's primary model supports the feature, since no other model enters the check. The event is placed in the SendEvents `events` array with its type set to `system.message`.

```json
{
  "events": [
    {
      "type": "system.message",
      "content": [{ "type": "text", "text": "Report measurements in metric units." }]
    }
  ]
}
```